`text_delta` is the delta type that holds text in the Claude API's raw SSE (Server-Sent Events) stream, used by clients that call the API over HTTP without an SDK. It appears inside a `content_block_delta` event, as the `type` of the `delta` object, and the characters themselves are in `delta.text`.

```
event: content_block_delta
data: {"type":"content_block_delta","index":0,"delta":{"type":"text_delta","text":"Hello"}}
```

The event's `index` identifies the content block that the text belongs to.